**Troubleshooting a Promptfoo eval of Claude summaries**

These entries apply to the Python analysis in the Claude Cookbook guide "Summarization with Claude" (August 7, 2024), which evaluates summaries with Promptfoo, an open source LLM evaluation toolkit.

*No pass rates appear after re-running the eval.* The lookup builds column names from hard-coded provider labels and skips any name it cannot find:

```python
models = ["3.5 Sonnet", "3.0 Haiku"]
col = f"[{model}] prompts.py:{prompt}_result"
if col in df.columns:
    pass_rate = (df[col] == "PASS").mean()
```

Those labels belong to the checked-in run of the older Claude 3.5 Sonnet and Claude 3 Haiku. For a new run, replace them with "Sonnet" and "Haiku", the provider labels in `evaluation/promptfooconfig.yaml`.

*Rows read UNKNOWN with a score of 0.0.* The guide's `extract_result` function searches each cell with `r"\[(PASS|FAIL)\]\s*\((\d+\.\d+)\)"`, which expects a bracketed PASS or FAIL followed by a decimal score in parentheses. When nothing matches, the function returns the fallback `"UNKNOWN", 0.0`.

*The `contains` eval fails often.* The guide observed this in its own results. The probable cause was that some documents lacked the information required in the XML tags. Study the results for strengths and weaknesses, and refine the eval itself when it misjudges performance.

*You planned to adjust `temperature` to change the summaries.* Sampling parameters such as `temperature` are not supported on current Claude models. The request parameter that the guide recommends tuning is `max_tokens`.